At a small logistics company, a Ruby worker follows an agent that reconciles shipping spreadsheets. The worker quits at the first reported problem, so it misses whatever the session does afterwards.

Claude Managed Agents treats an error and the end of a session as separate events. After a `:"session.error"` event, work can stay open, so the loop should log the problem and keep streaming. The event that signals an exit is `:"session.status_terminated"`. With the Ruby SDK's `client.beta` stream:

```ruby
stream = client.beta.sessions.events.stream_events(session.id)

stream.each do |event|
  case event.type
  in :"session.error"
    puts "\n[Error: #{event.error&.message || "unknown"}]"
  in :"session.status_terminated"
    break
  else
    # other event types
  end
end
```

The expression `event.error&.message || "unknown"` logs the message when one exists and falls back to `"unknown"` otherwise. The error branch has no `break`.